**Giving one color its own picture in commerce-agents**

Suppose a product comes in several colors and one color needs a different image. In Anthropic's commerce-agents repository, the shared title, description and image belong to the family record (the product with options), and any variant of that family is allowed to replace a field it would otherwise inherit. The replacement travels in the variant's compact row, the short entry listed inside the family's details. Besides the changed fields, that row carries just the variant's id, its option values, its price and its stock, with nothing repeated that matches the family.